Section 8.3.4 of the clinical trial protocol template in Anthropic's anthropics/healthcare repository is titled Time Period and Frequency for Event Assessment and Follow-Up. It asks writers to describe how adverse events (AEs) and serious adverse events (SAEs) will be identified and followed until resolved or considered stable. Recording and follow-up procedures, including the assessment tools used to monitor AEs, must be consistent with Section 8.2, Safety and Other Assessments. The duration of follow-up after events appear is also stated, for example 1 week or 2 months.